**Scheduled deployments and retired models**

A scheduled deployment in Claude Managed Agents (beta) starts sessions on a schedule, using a particular agent version. When the model that it uses is retired, the next scheduled run fails and the deployment stops starting sessions. The fix is to move the deployment to the new agent version, which should be done before the retirement date on the Model deprecations page.